**A member can't sign in to Microsoft 365 from Claude**

A failed sign-in with a work or school account can have several causes. The member may be using a personal Microsoft account instead of one tied to a Microsoft Entra tenant, or their Microsoft 365 license may be inactive. The tenant's admin consent may also be missing; it's granted either in Claude's connection flow or manually in Microsoft Entra ID. Finally, a Conditional Access policy can block the connection. An admin goes through these in turn when troubleshooting Claude's Microsoft 365 connector.